Setup instructions for a Ruby trivia-night question generator tell every contributor to edit a config file and type in a Claude API key. The project's lead would prefer that the code never mention the key.

With the Anthropic Ruby SDK, a client created with no arguments takes its API key from `ENV["ANTHROPIC_API_KEY"]` by default. These two lines therefore do the same thing:

```ruby
anthropic = Anthropic::Client.new(api_key: ENV["ANTHROPIC_API_KEY"])
anthropic = Anthropic::Client.new
```

Each contributor sets the `ANTHROPIC_API_KEY` environment variable, and the code uses the short form. One kind of key needs an extra step. If a contributor's key is a personal or service account key scoped to the organization, requests must also carry the workspace ID, which goes in the `anthropic-workspace-id` request header.